**What does the worked example in the claude-for-manufacturing supplier-bid contract walk through?**

It is a YAML example with made-up companies and sample data, covering black oxide for part PN-4471-B Rev 2, sourced because a customer quote needs it. Three records appear in order. First is a conforming bid from Example Finishing, with `fields_missing: []`. Second is an off-format bid from Example Metalworks, which quoted lot prices, so its unit prices are null, its `fields_missing` list names the gaps (currency and price validity among them), and it carries `restatement_requested: true`. Last comes the selection record, the record of the buyer's decision, which awards the conforming bid and shows `po_raised: false`.